# Decision guide: endpoint policy or per-tool `[Authorize]` in the MCP C# SDK

Tools in the MCP C# SDK are methods tagged `[McpServerTool, Description("...")]` inside a class tagged `[McpServerToolType]`, and they are registered on the HTTP transport:

```csharp
builder.Services.AddMcpServer().WithHttpTransport().WithTools<MathTools>();

[McpServerToolType]
public sealed class MathTools
{
    [McpServerTool, Description("Add two numbers together.")]
    public static double Add(double a, double b) => a + b;
}
```

Access can be checked on the whole MCP endpoint or on individual tools. The choice affects step-up authorization, in which a client that holds a valid token receives a `403` challenge and requests the scope it is missing.

**Choose an endpoint policy when clients should be able to ask for the missing scope.** Map the endpoint with `app.MapMcp(mcpPath).RequireAuthorization("mcp:tools")`, where `mcp:tools` is a named policy that checks the token's `scope` claim. The name matters, since `RequireAuthorization()` with no argument accepts any valid token. The SDK does not send a `403` challenge for you, so supply one through ASP.NET Core's `JwtBearerEvents`:

```csharp
OnForbidden = context =>
{
    context.Response.Headers.WWWAuthenticate =
        $"Bearer error=\"insufficient_scope\", scope=\"mcp:tools\", resource_metadata=\"{resourceMetadataUrl}\"";
    return Task.CompletedTask;
},
```

The `resourceMetadataUrl` variable holds the address of the server's Protected Resource Metadata document. With this header, the client learns exactly which scope it needs.

**Choose `[Authorize]` when the rule belongs to a single tool.** The SDK supports this attribute for per-tool authorization. Its limit is in how failure is reported: the client receives a JSON-RPC error, with no `403` challenge attached, and therefore has nothing from which to begin step-up authorization.